Whether an AI output needs human verification or can simply proceed is settled by review requirements and accuracy thresholds, which are set in quality standards. Satisfying regulators in several jurisdictions, with rules ranging from GDPR to FDA regulations and Good Practice (GxP) standards, is the role of compliance protocols. Anthropic's Enterprise AI Transformation Guide for Life Sciences counts both among the key components of AI governance.